**Could one of our own admins quietly switch off Access Transparency and stop the records of Anthropic staff access?**

No admin setting or API call does that. Access Transparency, which logs human views of your covered content by Anthropic personnel as `anthropic_access` activities in the Compliance API Activity Feed, can't be turned off in the Claude Console. It can't be turned off through the API either, so a script has no more power over it than a person clicking through settings.

One related control is worth telling apart from it. While the Compliance API is off, you can't read Access Transparency events, but Anthropic still records them during that time.